**Worked example: a two-turn CI investigation with the Claude Cookbook's observability agent**

The Claude Cookbook's Observability Agent notebook (published September 12, 2025) builds a Python agent with the `claude_agent_sdk` package and connects it to GitHub through an MCP server. MCP, the Model Context Protocol, is an open-source standard for connecting agents to external systems. The notebook wraps this agent in its own helper function, `send_query`, imported from `observability_agent.agent`.

An on-call engineer wants to know whether CI (continuous integration) for facebook/react is healthy and, if runs have failed, whether flaky tests are involved. That takes two turns in notebook cells.

**Turn 1: the broad question**

```python
from observability_agent.agent import send_query

result1 = await send_query("What's the current CI status for facebook/react?")
```

This is a plain call with only the prompt. In the notebook's recorded run, the agent first called `mcp__github__list_pull_requests` and `mcp__github__list_commits`. It then called `mcp__github__pull_request_read` three times and `mcp__github__get_commit` once. All four are tools of the GitHub MCP server.

**Turn 2: the follow-up**

```python
result2 = await send_query(
    "Are there any flaky tests in the recent failures? You can only make one tool call.",
    continue_conversation=True,
)
```

The second prompt names no repository, and it refers to "the recent failures" without listing them. It builds on the first turn, and `continue_conversation=True` is what makes the call continue that earlier conversation so the question can dig deeper.

The prompt also caps tool use in ordinary English with the sentence "You can only make one tool call." The recorded run shows exactly one call, to `mcp__github__search_issues`, before the agent gave its answer.